Priya maintains an internal script that sets up trust between her company's identity provider and Anthropic. Her error handler covers the usual HTTP failures, and a reviewer asks whether this particular call has a failure of its own that she has missed.

It does. The script calls Create Federation Issuer, a beta Claude API endpoint (`POST https://api.anthropic.com/v1/organizations/federation_issuers`) that registers an OIDC issuer Anthropic will trust for workload identity federation. Besides the general HTTP errors that any method can return, this endpoint can return the error code `sandbox_egress_restricted`, which comes with HTTP status 403.

Priya should add a branch for a 403 response whose `error.details.error_code` equals `sandbox_egress_restricted`, and keep her general handling for everything else. The call needs an OAuth access token with the `org:admin` scope; Admin API keys are not accepted.